A recipe-planning chatbot on Claude Opus 5.5 summarizes old turns in the background, and its developers are not using the `compact-2026-09-04` beta. Every few months a new engineer notices the lost reasoning and reopens the same debate.

Preserved thinking on the Claude API invalidates `thinking` blocks that follow an edited turn. The usual fix is an append-only form, which adds to the conversation while leaving what was already sent unchanged. Background compaction without that beta has no natural append-only form, so the outcome is a decision instead of a code change.

The migration report lists such shapes as "measured and decided" and records three things: what was measured, the cost of keeping the edit, and the setting chosen. That setting is `"error"`, which fails the request, or `"drop_block"`, which loses the reasoning and keeps serving. The next engineer reads the entry and moves on.